The Claude Agent SDK's session management functions (Python `claude-agent-sdk` v0.1.51 and later) read transcripts that already exist on disk. Those transcripts are written either by `query()`, the SDK function that runs a conversation, or by the Claude Code CLI. Earlier conversations must therefore exist before there is anything to list or browse. The Claude Cookbook session browser tutorial, for example, first runs three short conversations and captures their session IDs.